A junior marketer at a wedding stationery studio has two versions of a Pinterest ad, one with a flat photo of the invitations and one with a styled table setting. His manager asks him to find out which works better, and he has never set up a side-by-side comparison.

The pinterest-ads-ab-test skill addresses this. It belongs to Pinterest Ads Optimizer - Automations.app, a plugin in the Claude marketplace with 12 read-only Pinterest Ads skills. The skill designs or interprets a Pinterest Ads split test, meaning a comparison between variants, for creative, targeting or optimization.

His question is about creative, so after choosing "Add to Claude" on the plugin's listing he can use pinterest-ads-ab-test to design the test. The same skill covers the later step of interpreting the results once they come in.